**Claude can look but can't make changes**

Jamal coordinates projects at an events agency and uses Claude Desktop on 3P with his Microsoft 365 account. Claude searches and reads his content, but when he asks it to change something in Microsoft 365, the tool is either absent or fails. He ends up making every change himself.

His agency runs the local Microsoft 365 connector, the built-in server that calls Microsoft Graph from the device. Its write tools go missing or fail when the matching write scope, the Graph permission for that change, isn't listed in the `scope` field of the connector's entry.

The entry lives in managed configuration, so Jamal passes this to his administrator. The fix has two parts: add the write scope to the entry's `scope` field, and consent the same scope on the Microsoft Entra app registration.